A chat bot at a bicycle manufacturer is supposed to announce "update live" once dealer-support staff receive the newest build of a Claude add-on. The developer's draft repeats a check until the newest build and the delivered build are the same.

That design is unsafe in the Plugins API for Claude Enterprise organizations. A version saved in claude.ai or stored by a Git synchronization might wait for its content scan, and during the wait `latest_version_id` and `served_version_id` differ. While scanning is on, the waiting version is served only when its `content_scan` reads `completed` with `pass` or `warn`. It is then normally served without anyone choosing it.

It might also never be served, for example when the scan fails or an upload cancels the wait, so the bot should not poll for the pointers to match. It can read `GET /v1/organizations/plugins/{plugin_id}/versions/{version}` and report that version's `content_scan`.